**Is `chan_...` a corrupted project ID?**

*Every Claude project ID I've stored starts with `claude_proj_`. Today the Compliance API returned some starting with `chan_`, and I'm about to drop them as bad data.*

Keep them, because they are valid. Classic projects have IDs beginning with `claude_proj_`, and projects in the new projects experience, where Claude coordinates work in one ongoing conversation, have IDs beginning with `chan_`. The chat, file, and project endpoints for Claude Enterprise that read a project by ID accept both forms, so pass the value through unchanged. Store project IDs as opaque strings. When your code needs to know the kind, read `is_coordinated` (`true` for the new experience, `false` for classic) rather than parsing the prefix.